**A departing member's access and records in Claude Tag**

Cutting off a person's access to Claude in Slack within minutes, and turning off the routines they created in one-to-one direct messages, is what removal from the Claude organization does. It is an access change and erases nothing. Claude Tag continues to hold the person's direct-message conversations, notes, and Slack-to-Claude account link, and these remain until the Slack workspace is disconnected.